Public-domain dedications lack universal recognition, US and EU patent law give different readings of GPL-3.0's patent clause, and courts have not broadly tested AGPL's network trigger, according to Anthropic's claude-for-legal ip-legal plugin. Because enforceability varies this way, a review memo names the governing law chosen for any downstream distribution and calls attention to jurisdictions the team's practice profile marks as escalate. The part of the memo that does this is the jurisdiction note in the plugin's `/oss-review` skill.